**`constant.ValueOf` and the `shared/constant` types (Claude Go SDK v2)**

`constant.ValueOf[constant.AgentMessage]()` returns the value of the type `constant.AgentMessage`. Both come into play in v2 of the Claude Go SDK, the version for Claude API version `2026-10-21`, where a required field with one possible value uses a type from the `shared/constant` package rather than its own single-member enum.

```go
constant.ValueOf[constant.AgentMessage]()
```

Any variable, struct field, or parameter in your code that was declared with one of the removed enum types takes the field's new type, and `constant.AgentMessage` is one example.